**Q: Beyond up or down, what can I learn about an MCP server from the Python Agent SDK's status call? I'd love the failure reason and the tool list.**

Both are among the optional fields. An `McpServerStatus` entry from `ClaudeSDKClient.get_mcp_status()` can carry five of them next to the required `name` and `status`:

- `serverInfo`: the server's name and version, as `{"name": str, "version": str}`
- `error`: the error message if the server failed to connect
- `config`: the server's configuration, an `McpServerStatusConfig`
- `scope`: the configuration scope, a string
- `tools`: the server's tools, each with `name` and `annotations` fields

Any of these may be missing, so read them with `.get()`:

```python
def describe(server):  # one McpServerStatus entry
    print(server["name"], server.get("error"))
    for tool in server.get("tools", []):
        print(tool["name"])
```